Reading a profile, looking up orders and checking inventory can be written as three function calls in a single script, in place of three round trips through Claude's context. On the Claude API, Claude can write such a script itself, treating each tool as a function, and the code execution container that Anthropic hosts runs it. Composing tool calls into code this way is called programmatic tool calling, or PTC.